A test engineer has spent a morning chasing a failing suite that passes on her laptop. The job's summary line says tests failed, and a teammate shrugs that the build machines are flaky again.

Anthropic's oncall-kit addresses this in the fourth first check of its example runner-infra triage reference, a fictional worked example for CI runner failures: "Read one dead job honestly." That means the full log, not the summary. The reason given is that OOM (out-of-memory) and disk-full failures masquerade as test failures and as "runner flakiness" equally well, so both her explanation and her teammate's could be the same resource problem in disguise. She picks one job that died, opens its complete log, and reads it for signs of memory or disk running out before accepting either label.